**Using a claude.ai chat in Claude Code while leaving it in place**

You may want Claude Code to draw on a plan you worked out in a claude.ai chat while the chat remains in your list, unarchived. The Claude Desktop Code tab supports this for local sessions, through an option that is being released gradually. Be aware that a copy of the chat ends up on your computer and survives if you delete the chat. To do it, go to the local session's prompt box, enter `@`, and select the chat.